**Our in-house automation library can navigate and take screenshots but can't do much else yet. Is it all or nothing if we want to connect it to Claude's browser use tool?**

Partial support is fine. In the Python and TypeScript SDKs, where the browser toolset class is in beta, a driver is your subclass of `BetaAbstractBrowserToolset20260801`. You override only the members (the individual browser actions, such as `navigate` or `screenshot`) that your browser supports. Each member you leave unimplemented goes to the API marked as disabled. Should Claude call one regardless, the SDK answers with an error and the run carries on.

One exception applies. If your class overrides `execute`, the SDK counts every member as implemented, so Claude is offered every member that's on by default. Turn off the ones you can't serve with `configs`.